Where does model inference run, and where is data stored at rest? Claude Platform has a control for each question. The location of inference is governed by inference geo, while the location of stored data is governed by workspace geo. Together these two controls make up the feature named data residency.